**`data` array of List Workspace Rate Limits**

`data` is the array of WorkspaceRateLimit entries returned by the Claude API's List Workspace Rate Limits endpoint. By default it has one entry per group with at least one override. With `include_inherited` set to `true`, it has one entry per group that the workspace can see and that has organization-level limits. Every entry carries `type` (always `workspace_rate_limit`), `group`, `limits`, `models`, `rate_limit_id` and `workspace_id`.

```json
{
  "group": {"id": "id", "display_name": "display_name", "type": "model_group"},
  "limits": [{"org_limit": 0, "source": {"type": "workspace"}, "type": "type", "value": 0}],
  "models": ["string"],
  "rate_limit_id": "rate_limit_id",
  "type": "workspace_rate_limit",
  "workspace_id": "workspace_id"
}
```